**`'transporter'`: the option that carries a working timeout (Claude API PHP SDK)**

`'transporter'` is a `requestOptions:` key that hands the Claude API PHP SDK an HTTP client to use, such as `GuzzleHttp\Client`. It is where a real timeout gets configured, with the value given in seconds in Guzzle's own `'timeout'` setting. The SDK also has a request option called `'timeout'`, but it doesn't enforce that option, so setting it alone changes nothing.

```php
use Anthropic\Client;
use GuzzleHttp\Client as GuzzleClient;

$client = new Client(requestOptions: [
    'transporter' => new GuzzleClient(['timeout' => 5.0]),  // seconds
    'maxRetries' => 2,
]);
```